Notes for a Claude Enterprise rollout are scattered across a consultant's notebook, two chat threads and a half-finished slide. She wants a single plan that grows as she works through the training.

Claude Academy's Claude Enterprise deployment course provides one, called the work-along companion. It is a rollout plan filled in lesson by lesson, and it can be downloaded in two formats with the same content: an editable Word document or a fillable PDF.

In the lesson on owners and intake, she completes the intake questionnaire, which flags the rollout decisions needing extra attention and explains each flag. She can copy that result into the companion, recording it in the section labeled Lesson 2.